**Trajectory saving in an eval harness**

Trajectory saving means that an eval harness for a Claude API application writes out the full record of each (case, rep), where a rep is one repeated trial of a case. The record holds every message, every tool call with its result, and every error. The grader's own inputs and outputs are stored with it. Among the habits that make an eval debuggable, this one has the highest leverage.